**Claude Agent SDK: the condition on skipping preserved-thinking migration**

The Claude Agent SDK, when it manages an application's conversation history, leaves nothing to migrate for preserved thinking, provided the system prompt passed to it stays the same. Preserved thinking ties each `thinking` block to the system prompt, tools and messages that came before it, so a changing system prompt removes the exemption. Claude Code, claude.ai and Claude Managed Agents carry no such stated condition: an application whose history one of them manages has no migration to do.